A developer building an agent that answers questions about one framework might want its web lookups confined to that framework's own sites. Another might want broad web access minus a few unreliable domains. Claude Managed Agents (beta) has an option for each on its built-in web search and fetch tools: the first developer sets an allowlist of domains, and the second sets a blocklist of domains. The restriction is optional, so the tools also work with neither list.